Claude handles the most critical functions of the customer support platform built by Gradient Labs, according to Anthropic's case study. The first is understanding customer queries within the context of the company's knowledge graph so that responses are accurate. The second is executing standard operating procedures (SOPs), which involves determining the next appropriate steps and using relevant tools. Dimitri Masin of Gradient Labs cited Claude's proficiency and effectiveness in these two areas.